Adaptive thinking and extended thinking get different treatment in a Claude API prompt cache pre-warm, the `max_tokens: 0` request that writes the cache before real traffic. Adaptive settings, `thinking={"type": "adaptive"}` in Python plus the effort value, can be copied into it. Extended thinking cannot be: `thinking.type: "enabled"`, which only Claude 4.6 and earlier models and Claude Mythos Preview accept, is rejected with `invalid_request_error` when it is paired with `max_tokens: 0`.